Pricing from a revision of the plans that has since been superseded means quoting the wrong job. To avoid that, Claude is instructed to begin any drawing or plan sheet by checking its revision, date and scale, and by seeing whether it is preliminary or issued for construction. All of that is found in the sheet's title block, and reading it before anything else is a rule of the proposal-builder skill, part of Anthropic's Small Business plugin.